**I thought `setMcpServers()` replaced every MCP server in the session. Why are some still running after I left them out?**

It doesn't replace everything. In the TypeScript Agent SDK, outside a cloud session, leaving a server out of a `setMcpServers()` call disconnects it in just two cases: an earlier `setMcpServers()` call added it, or it is an in-process SDK server. Claude Code lists those servers in the `removed` array of the result.

All other servers keep running and don't appear in `removed`. That group includes stdio, HTTP and SSE servers from the `mcpServers` option, servers defined in settings files, and servers that plugins provide. A stdio server you configured through `mcpServers`, for example, stays up even when your call names nothing at all.